**Test this connection and TLS client certificates**

**Test this connection** is a button in the in-app configuration window of Claude Desktop on 3P that shows a managed MCP server's tools or the error that it returns. For a server that uses a TLS client certificate (mutual TLS), the test can pass whether or not the server accepts connections without a certificate. Because of this, also check that the server connects under **Plugins > Your plugins > Show all**.